**Q: Customer's Claude Console org is linked to my app. How do I mark a request so they get charged and not me?**

With linked billing (beta), the payer is set on each request to `/v1/messages` or `/v1/chat/completions`. A customer-paid request carries three things:

- the ID of the user profile that you created for that customer organization
- the billing beta header
- `billing_policy` with `bill_to` set to `user_profile`

To pay for usage yourself, send the request without `billing_policy`. An existing link doesn't decide the payer, so your code has to add these values on every request that the customer should pay for. The exact header values are listed in the Claude Platform Docs.